Reading the Security posture results of several organizations through Claude Platform's Compliance API takes one request per organization. No paging loop is needed, since each response is unpaginated. A client that wants a single security control or a summary has no dedicated subresource to call, so it works from the full response. In all of these cases the request is the same: a `GET` to `/v1/compliance/organizations/{organization_id}/security_posture`.